**Deciding per request what document expertise is on offer**

Each Claude Messages API call that uses Agent Skills states which of them are available to Claude. To offer Word document creation, for instance, a developer writes an object with three keys and places it in a list:

```python
{"type": "anthropic", "skill_id": "docx", "version": "latest"}
```

That list is named `skills`, and it sits inside the request's `container` parameter, which gives the path `container.skills`. Code execution is required for Skills and is enabled separately through `tools`.